The Voluum plugin for Claude, which connects Claude to the Voluum performance-marketing tracking and analytics platform, lists six tools that share the naming pattern `any_..._created`. They are `any_affiliate_network_created`, `any_campaign_created`, `any_flow_created`, `any_lander_created`, `any_offer_created` and `any_traffic_source_created`. The middle part of each name is a Voluum object type: affiliate network, campaign, flow, lander, offer or traffic source.